**Naming the MCP server in a tool use block**

To represent the use of a tool from a Model Context Protocol (MCP) server in a request to Claude's beta Messages API (`POST /v1/messages`), the block has to say which server is involved. The required `server_name` string does that. The same block must also supply `name`, `id` and an `input` map, and it can include `cache_control`. Its schema name is `BetaMCPToolUseBlockParam`, and its `type` value is `mcp_tool_use`.